**Q: A colleague told me Claude's finance connectors go beyond market data, into expert networks and data rooms too. Is she right?**

A: She is. Anthropic's guide "Claude for the financial industry" lists MCP connectors, which give Claude access to a data source over the Model Context Protocol, in several categories besides credit and market data. Industry research and expert networks are covered by GLG, Guidepoint, IBISWorld and Third Bridge. News and real-time feeds come from Aiera and MT Newswires. For diligence and data rooms, the list has Chronograph, Egnyte and SS&C Intralinks. Productivity and collaboration connectors are Asana, Box, Google Workspace, Microsoft 365, SharePoint and Slack.